**Keeping Claude from guessing about a tool**

To stop Claude from guessing whether a tool fits a request or which value to send, the developer has to put their own knowledge of the tool into words. A few extra sentences are often enough. They should state the job the tool performs, the situations that call for it, its limits, and the values expected by each input. Writing those four things down for every tool on an MCP server gives Claude the facts that it cannot get from the code, which it never sees.